An operations analyst at a hotel chain runs a cleanup job that removes outdated allow-or-block entries from Claude Tag. The job currently prints "done" after every call without reading the reply, and she wants its log to show which entry was actually removed.

The reply holds that information. Each entry is a Bundle Domain, and the beta Claude API's Delete Bundle Domain method (`DELETE /v1/organizations/claude_tag/bundles/{bundle_id}/domains/{domain_id}`) answers a successful call with HTTP 200 and a `BetaClaudeTagDeletedBundleDomain` object that confirms the deletion:

```json
{
  "bundle_domain_id": "bundle_domain_id",
  "type": "bundle_domain_deleted"
}
```

The `type` field is `"bundle_domain_deleted"`, and `bundle_domain_id` is a string with the identifier the Bundle Domain had. Her job can check `type` and log `bundle_domain_id`. The response field is named differently from the path parameter, which is `domain_id`.